A consultant ships the same file-inventory script to four clients, and each one reaches Claude by a different route. She wants to know which part of the file lookup changes from client to client.

The lookup is Claude's Get File Metadata endpoint, `GET /v1/files/{file_id}`, from the beta files group. All four request forms end in `/v1/files/$FILE_ID` and send `anthropic-version: 2026-10-21`. The base URL differs, and so does authentication:

- **Claude API** at `api.anthropic.com`: `Authorization: Bearer $ANTHROPIC_API_KEY`.
- **Claude Platform on AWS** at `aws-external-anthropic.$AWS_REGION.api.aws`: SigV4 request signing with AWS credentials, through curl's `--aws-sigv4` option.
- **Google Cloud, Anthropic managed** at `claude.googleapis.com`: a Bearer access token from `gcloud auth application-default print-access-token`.
- **Microsoft Foundry** at `$ANTHROPIC_FOUNDRY_RESOURCE.services.ai.azure.com`: `api-key: $ANTHROPIC_FOUNDRY_API_KEY`.

She moves the base URL and the authentication step into per-client settings and shares the rest of the script.